**`opusplan` in Claude Code and the variables it reads**

`opusplan` uses two models in Claude Code, and Plan Mode decides which one applies. While Plan Mode is active, `opusplan` uses the model ID in the `ANTHROPIC_DEFAULT_OPUS_MODEL` environment variable. When Plan Mode is not active, it uses the model ID in `ANTHROPIC_DEFAULT_SONNET_MODEL`. These are the same two variables that set what the `opus` and `sonnet` aliases resolve to. The IDs shown here are placeholders.

```bash
export ANTHROPIC_DEFAULT_OPUS_MODEL="your-opus-model-id"      # Plan Mode active
export ANTHROPIC_DEFAULT_SONNET_MODEL="your-sonnet-model-id"  # Plan Mode not active
claude
```